**Briefing: what plugin-dev's skill-development skill asks authors to concentrate on**

The skill-development skill is one of seven skills in the plugin-dev toolkit for Claude Code plugins, published in anthropics/claude-plugins-official. It closes its guidance by naming three priorities for effective skills that load when needed and provide targeted guidance: strong trigger descriptions, progressive disclosure, and an imperative writing style.

A trigger description is the `description` field in a skill's frontmatter; together with `name`, it determines when Claude uses the skill. Progressive disclosure means keeping core concepts in SKILL.md and moving detailed material into files that load only when needed, such as those in `references/`. Imperative style means direct instructions, such as "Validate the input before processing," rather than second-person phrasing.

The final stretch of the skill's workflow is where these priorities get checked. Step six, validate, reviews the description, the writing style and the organization. Step seven, test, verifies that the skill loads on the triggers it is expected to load on. Step eight, iterate, improves the skill based on how it is used.

Authors who want more than the workflow itself have a bundled reference to read. The skill-development skill ships `references/skill-creator-original.md`, which contains the full original skill-creator content and is the place to go for the complete skill-creator methodology.